Someone at Daniel's company connected a storage bucket to the Claude organization last quarter. Daniel, who maintains the infrastructure inventory, cannot tell whether it sits on Amazon or Google.

The Compliance API activity feed in the Claude API has the record. An `org_external_storage_created` activity means that an organization registered a storage bucket it owns as External Storage.

```http
GET /v1/compliance/activities?activity_types[]=org_external_storage_created
```

Inside each result, `provider_config` gives the bucket's cloud provider and its settings there. It comes in one of two shapes. An `Aws` object describes an Amazon S3 bucket, and a `Gcp` object describes a Google Cloud Storage bucket. Daniel's importer therefore parses two variants of the field. This activity covers registration only: the feed reports activation, which follows verification, as a separate `org_external_storage_activated` activity.